**How to move a Claude API app from the `fallbacks` parameter to client-side fallback**

Suppose an app on the Claude API currently sends the `fallbacks` request parameter, and the team wants the SDK to handle refused requests instead. Client-side fallback does that. It is SDK middleware that retries a refused request on fallback models that you list. The feature is in beta on the Claude API, Amazon Bedrock (bedrock-runtime included), Claude Platform on AWS, Microsoft Foundry, and both the Anthropic managed and Google managed forms of Claude Models on Google Cloud.

1. **Take `fallbacks` out of every request that the new client sends.** The parameter and the middleware do the same job, so the SDK refuses the combination and raises an error before anything is sent. A request that must keep `fallbacks` has to go through a client with no middleware.

2. **Route calls through the beta Messages method.** Use a method in the beta namespace, such as `client.beta.messages.create`. The middleware lets calls outside that namespace pass through untouched, so a refusal on such a call is never retried.

3. **Give the middleware at least one fallback model.** With an empty list, it is switched off.

4. **Carry one state object through each conversation.** The state object records which model answered. Pass the same object with each request of the conversation. If it is missing, there is no such record, and every turn starts at the first model again.

When no retry happens after the migration, check steps 2 and 3. When retries happen but later turns keep returning to the first model, check step 4.